**Q: I'm writing Go against the Claude Enterprise Plugins API. Which field tells me whether members get the newest plugin version automatically, and what's the default?**

Check `ServedVersionPinned`. That is the name in the Go and C# SDKs. The Java and PHP SDKs call it `servedVersionPinned`, and the API's JSON field is `served_version_pinned`.

The default is `false`, which means the served version (the one members receive) normally follows the newest version. The word "normally" matters: with content scanning on, a version saved in claude.ai or stored by a Git synchronization might wait for its scan before being served. To see what members have right now, read `served_version_id` and compare it with `latest_version_id`.